**What does `managed-agents-2026-04-01` cover?**

*Claude API, Managed Agents. One header for everything, or one per resource?*

Nearly everything sits behind that one value. Managed Agents is in beta, and the `managed-agents-2026-04-01` beta header enables these eleven areas:

- Agents
- Environments
- Sessions
- Events
- Session Resources
- Session Threads
- Outcomes
- Multiagent
- Vaults
- Credentials
- Deployments

You therefore don't need separate headers for, say, vaults and deployments. Memory Stores are missing from the list because their endpoints use a different header, `agent-memory-2026-07-22`, in place of this one. On raw HTTP, the main header is written as follows:

```
anthropic-beta: managed-agents-2026-04-01
```